**Which `stop_reason` signals a rate limit?**

*Writing my `match response.stop_reason` block for the Claude API. What are the values for rate limiting and server failures?*

Those aren't stop reasons. A `stop_reason` is part of a successful Messages API response and explains why generation ended. Failed requests return a 4xx or 5xx HTTP status with error details, and they need separate handling. In the Anthropic Python SDK, catch `anthropic.APIStatusError`:

```python
client = anthropic.Anthropic()

try:
    response = client.messages.create(
        model="claude-opus-5-6",
        max_tokens=1024,
        messages=[{"role": "user", "content": "Hello!"}],
    )
    if response.stop_reason == "max_tokens":
        print("Response was truncated")
except anthropic.APIStatusError as e:
    match e.status_code:
        case 429:
            print("Rate limit exceeded")
        case 500:
            print("Server error")
```

Keep both paths: the `except` branch for requests that failed, and the `stop_reason` check for those that returned a message.